**Why a cost report's bounds snap to whole hours**

A call to `GET /v1/organizations/analytics/cost` asking for 10:30 to 14:15 comes back covering 10:00 to 14:00, because each end of the range is rounded down to the hour. The rows total that whole period instead of dividing it up. This is how the Claude API's Get Cost By Dimension endpoint behaves whenever `time_bucket_width`, the parameter that sets bucket granularity, is not supplied. The endpoint is in beta and returns a 400 error to organizations with HIPAA readiness enabled.

```http
GET /v1/organizations/analytics/cost?starting_at=2026-09-01T10:30:00Z&ending_at=2026-09-01T14:15:00Z
anthropic-beta: analytics-usage-cost-2026-08-24
```